**Q: Does the Claude apps gateway run the same SSRF checks on every upstream, whatever the provider?**

No. The full server-side request forgery (SSRF) guard, which resolves DNS, blocks link-local and cloud-metadata addresses (plus loopback and `0.0.0.0` by default), and pins the connection to the resolved IP, applies to `provider: anthropic` upstreams. For upstreams other than `provider: anthropic`, the Claude apps gateway checks when it loads the config: it refuses a `base_url` that names a blocked address or a metadata hostname. After that, the provider's SDK makes the connection without the DNS check.